**We add and drop tools per request. Does that affect prompt caching?**

*Our agent picks a subset of tools for each Claude API call. The system prompt wording is fixed apart from a request ID, so I assumed the cache was safe.*

You have described two silent invalidators, meaning inputs that break the prompt cache without an error. The cache matches on the request prefix, and any changed byte invalidates everything after it. Known causes include:

- a tool set that varies between requests, as yours does
- a UUID in the system prompt, which your request ID may be
- `Date.now()` in the system prompt
- non-deterministic key ordering

Keep the tools and the system prompt identical between calls. Then read `response.usage.cache_read_input_tokens` in your TypeScript code: zero across repeated identical-prefix requests means that an invalidator remains.